**Which older content still matters once a conversation is compacted**

In a long Claude API conversation with a model that has preserved thinking, such as Claude Fable 5.2, older messages can fall outside the prefix check that validates resent thinking blocks. `system` and `tools` remain in scope, as do messages from a certain boundary onward. For async tools, any call unfinished at the boundary is compared too, together with the latest result it had before that point. The boundary is the threshold compaction block, which comes from compaction at a token threshold.